Setting spend limits for many members of a Claude Enterprise organization is a job with its own programmatic route. Member limits are one of three levels of spend limit, the others being org and group, and Anthropic names the Admin API as the way to set them at scale. The webinar "Controlling Cost and Maximizing Value: Guidance for Enterprise Admins" covers this use of the Admin API under cost control.